A scrum master spends the start of each sprint reading oversized tickets and cutting them into pieces that a developer can pick up. He wonders whether a coding assistant has ever been used for that planning work. In Medgate's three-month pilot, it was. Anthropic's case study reports that the telemedicine company's use of Claude Code extended beyond coding to project management. Claude Code analyzed Azure DevOps issues and Jira tickets. From them it automatically generated implementation plans and broke complex healthcare features down into manageable tasks. The pilot, run with the Swiss consulting firm OWT, covered four teams and approximately 15 engineers, and it rested on OWT's framework, which integrates AI at every stage from requirements definition through testing and deployment.